Two teams can both move from Amazon Bedrock to Claude Platform on AWS and face different amounts of work. One posts Messages API bodies to `/anthropic/v1/messages` on `bedrock-mantle.{region}.api.aws`, and its body format needs no conversion. The other calls Converse or InvokeModel on `bedrock-runtime.{region}.amazonaws.com` and must convert both requests and responses to Messages API shapes. The first team uses Claude in Amazon Bedrock, known as `bedrock-mantle`. The second uses Claude on Amazon Bedrock, known as `bedrock-runtime`.